**Requirements of the Managed Agents TypeScript MCP server quickstart**

The TypeScript MCP server quickstart for Claude Managed Agents, in anthropics/claude-quickstarts, needs four things: Bun, version 2.0 or later of the `ant` CLI, `@anthropic-ai/sdk` ≥ 1.0.0, and Anthropic authentication. The CLI installs with Homebrew:

```bash
brew install anthropics/tap/ant
```

Authentication can take either of two forms. You run `ant auth login` once, or you get an API key from platform.claude.com and put it in `.env` as `ANTHROPIC_API_KEY`.